`ValueError` surfaces during stream iteration in the Anthropic Python SDK when a tool with `eager_input_streaming` receives JSON that cannot be parsed at all. The exception fires before the `tool_use` block completes, which leaves no `tool_use_id` for an error `tool_result` to refer to. A manual loop responds by sending the identical request again:

```python
except ValueError:
    json_retries += 1
    if json_retries > 2:
        raise
    continue
```

The `continue` returns to the top of `while True:` with `messages` unchanged. The counter sets a fixed cap, so the loop stops re-sending and re-raises once the cap is passed.